**Q: What did TAMKO's CEO say was the toughest part of changing how people work with AI, and what happened to the early adopters?**

David Humphreys of TAMKO Building Products said the hardest habit to change is how people were taught to look things up, which he called the card catalog method: find the books, take notes, write the outline. The bigger shift, in his view, is letting AI tell you what to do instead of assuming you already know.

He rewarded those who led the way, joking that "the prize for winning the pie-eating contest is more pie." An assistant general manager who was part of the breakthrough at the Columbus, Kansas, plant was taken out of the plant and made TAMKO's evangelist. At the time of Anthropic's interview, he was leading TAMKO's AI Operations Task Force, going plant by plant.